Seeing which model is active and what percentage of context it has used, right below the Claude Code prompt, takes one `jq` command. The command prints `.model.display_name` in brackets, followed by `.context_window.used_percentage` and the text `% context`. Install `jq` first, and note that the command is written to run in a shell. Place it in the `statusLine` key of a settings file, where `"padding": 2` gives the line two characters of horizontal spacing:

```json
{"statusLine": {"type": "command", "command": "jq -r '\"[\\(.model.display_name)] \\(.context_window.used_percentage // 0)% context\"'", "padding": 2}}
```